A portfolio administrator points out that her firm's platform already bundles some accounts into family groups. She asks whether those bundles can be trusted so the advisor doesn't have to confirm each account.

Anthropic's Claude for Financial Advisors plugin says not fully. Its rules for account-only systems, those whose records are accounts and the people or entities that own them, state: "A household grouping is a hint, not an answer." Some systems do group accounts into households of their own. When an account sits in the same group as one the advisor has already confirmed, Claude can put it on the list as a candidate, labeled with that grouping so the advisor can see why it appeared. The grouping does not add the account to the household. The advisor still says which accounts belong.